A single Java class that both revises an agent and messages one of its sessions imports from two places. For Claude Managed Agents, Anthropic's Java SDK separates the beta classes by what they act on. Messaging a session relies on two classes, `BetaManagedAgentsUserMessageEventParams` and `EventSendParams`, found under `com.anthropic.models.beta.sessions.events`. Updating the agent relies on `AgentUpdateParams`, which is elsewhere, under `com.anthropic.models.beta.agents`.

```java
// messaging a session
import com.anthropic.models.beta.sessions.events.EventSendParams;
import com.anthropic.models.beta.sessions.events.BetaManagedAgentsUserMessageEventParams;
// updating an agent
import com.anthropic.models.beta.agents.AgentUpdateParams;
```